# Code review: a shell check for a blocked directory connector

A script for a Claude Enterprise organization was meant to read a Connector Request Block, the Claude Connectors API object that keeps members from asking for one directory connector. The API is in beta and is unavailable to Claude Platform (Claude Console) organizations and to those with HIPAA readiness enabled. The submitted version:

```bash
curl https://api.anthropic.com/v1/organizations/connector_request_blocks/$BLOCK_ID \
    -H 'anthropic-version: 2026-10-21' \
    -H "Authorization: Bearer $ANTHROPIC_API_KEY"
```

**Comment 1: the required beta header is missing.** Get Connector Request Block needs `anthropic-beta: ce-connectors-2026-09-16` on every request. As written, this call gets a `404`, the same response a nonexistent endpoint would give, whichever connector it asks about.

**Comment 2: `BLOCK_ID` names something that does not exist.** Blocks are not assigned IDs. The API addresses each one by `directory_connector.id`, which identifies the blocked connector. The variable name will send the next maintainer looking for the wrong value.

**Comment 3: document where the value comes from.** The path parameter is `directory_connector_id`, a string holding the ID of the connector's listing in the connector directory. It starts with `mcpd_`, and it matches `directory_connector.id` on Connector Requests as well as on Connector Request Blocks.

The corrected version:

```bash
# DIRECTORY_CONNECTOR_ID: directory listing ID, prefixed mcpd_
curl https://api.anthropic.com/v1/organizations/connector_request_blocks/$DIRECTORY_CONNECTOR_ID \
    -H 'anthropic-version: 2026-10-21' \
    -H 'anthropic-beta: ce-connectors-2026-09-16' \
    -H "Authorization: Bearer $ANTHROPIC_API_KEY"
```